**One Python call, read line by line**

The call below creates a session for an agent built in the Claude Console. It uses the Python SDK and Claude Managed Agents, a beta on the Claude API and Claude Platform on AWS. The variable `client` holds the SDK client.

```python
session = client.beta.sessions.create(
    agent="agent_01J8XkN5uT3vHpLqRfWdY2",
    environment_id="env_01K2mPsT7hNwR4jXuLvCqD8",
    title="My first session",
)
```

**`client.beta.sessions.create(`** The method is reached through `beta` and then `sessions`.

**`agent=`** This argument carries the agent ID copied from Console. Its name is `agent`, with no `_id` suffix.

**`environment_id=`** The environment ID, also copied from Console, goes here. Unlike the line above it, this name does end in `_id`.

**`title=`** The session gets a title, in this case "My first session".

**What happened beforehand.** No model, system prompt or tool list appears in the call, because the agent was configured in Console's visual builder and is referenced here by ID. The developer then tested it with Console's inline session runner and copied the two IDs once it worked as expected.

**What remains afterward.** The new session is a stateful resource. Its transcript persists until the developer deletes it.

**Which data rules apply.** `/v1/sessions` is one of three endpoints covered by the Managed Agents data handling rules, together with `/v1/agents` and `/v1/environments`. Under those rules the feature is not eligible for HIPAA. It is not eligible for zero data retention (ZDR) either, apart from self-hosted Managed Agents under Legacy ZDR.